**No separate web framework for an MCP TypeScript SDK server**

An MCP server that takes requests from Claude over HTTP needs something to receive them, yet Claude's JavaScript MCP quickstart never installs a web framework on its own. Its install command is just:

```bash
npm install @modelcontextprotocol/sdk zod
```

Express arrives as a dependency of the MCP TypeScript SDK, and the SDK hands over an app that already parses JSON and includes localhost protection. The function that provides this app is `createMcpExpressApp()`, found in `@modelcontextprotocol/sdk/server/express.js`.